`caused_by_incident` is the last field of the findings JSON defined by the `incident-triage-runbook` skill in Anthropic's "Ship Your First Managed Agent" workshop (anthropics/cwc-workshops). The template leaves it empty:

```json
"caused_by_incident": null
```

The runbook's instruction for filling it reads: "Set `caused_by_incident` to another page's id when your service is a victim of it." A page here is an on-call alert, so the field points from the investigated service's incident to the other incident that caused it.